The **Sign-up with Claude** column in a connector's row in the Claude Console reports the status of sign-up from your connector (beta); Anthropic sends no email with the review result. **Test link only** means the **Continue with Claude** dialog box appears only on the test page. **In review** means Anthropic is reviewing the connector. **Live** means the dialog box reaches your users within about 2 hours. **Not approved** means you can contact Anthropic support for the reason and request the review again.